**Worked example: a rarely used Claude Code skill loses its description**

Dana has installed many skills in Claude Code. Her everyday ones trigger normally, but `release-notes`, which she seldom invokes, no longer matches her requests.

**Diagnosis.** Claude Code puts a listing of skill names and descriptions into context, with a character budget of 1% of the model's context window. Names are never removed. On overflow, descriptions are dropped starting with the least-invoked skills, so `release-notes` stays listed while its keywords disappear.

**Reading the size.** Dana runs `/context` and looks at the Skills row. It reports the listing's size after the budget has been applied, which is what the model receives. A colleague on a version earlier than v2.1.196 would get a different kind of figure: the row then counted the full text of every description and could be several times the configured budget.

**Freeing room.** She picks a low-priority skill that needs no description and adds an entry for it in the `skillOverrides` setting:

```json
"deploy": "name-only"
```

That skill now lists by name alone, leaving budget for others.

**Trimming the text.** Dana then shortens the `description` and `when_to_use` fields of `release-notes` and puts the key use case first. Their combined text is capped at 1,536 characters per entry whatever the budget is, unless she changes the cap with the `skillListingMaxDescChars` setting.